A hotel group's IT lead, Marcus, wants new staff to be reachable when callers search for an employee by name. His script will add and remove people, sometimes for one property only, and he wonders whether per-property changes need extra permissions.

They don't. The granular OAuth scopes reference in the Zoom plugin for Claude maps each Zoom Phone endpoint to its permission strings, called scopes. The Dial by Name Directory group uses three, each in `:admin` and `:master` form:

- `phone:read:directory` lists users.
- `phone:write:directory` adds users.
- `phone:delete:directory` deletes users.

These same three cover the site-specific endpoints. "List users in a directory by site" takes the read scope, "Add users to a directory of a site" takes the write scope, and "Delete users from a directory of a site" takes the delete scope. A full string looks like `phone:write:directory:admin`.